The person who organizes internal learning at a chipmaker is choosing one session to recommend to a mixed group. It includes circuit designers, verification staff, layout specialists and a director who is pushing AI adoption. He worries that a general talk on coding tools will miss most of them.

"Claude Code for Semiconductor Teams," an on-demand webinar with Anthropic's Applied AI team, addresses this audience directly. Anthropic says the session is built specifically for semiconductor engineers and leadership. It names four kinds of attendee: people in design, people in verification, people in physical implementation, and people driving AI innovation across the organization. Each member of his group matches one of those, including the director, since the session covers leadership as well as engineers. He can share the page at https://claude.com/resources/webinars/claude-code-for-semiconductor-teams with the whole group.